**"Minimize tool calls" in a Claude Sonnet 5.5 prompt**

"Minimize tool calls" is an example of prompt language that discourages tool use, as is "only use tools when strictly necessary." Removing such lines is the first step when Claude Sonnet 5.5 replies from training knowledge on chat or knowledge-work tasks. The model sometimes does this even though a web search would reveal details that have since changed, including what is allowed, required, or charged. Research and support products depend on current details, so the cleanup matters most for them.